**Wrapper and IDE errors in Claude Code**

Wrapper and IDE errors are messages printed by the program that launches Claude Code rather than by Claude Code itself. The category includes `Claude Code process exited with code N`, `Subprocess initialization did not complete within 60000ms`, `Claude Code didn’t finish starting in time`, and `The connection to Claude Code ended before this message completed`. They are the exception among runtime errors: the others apply across the CLI, the Desktop app, and cloud sessions, since all three wrap the same Claude Code CLI.